`input_tokens`, `cache_creation`, `cache_read_input_tokens` and `output_tokens` on `response.usage` are the Anthropic Python SDK fields needed to cost one Claude API request. `cache_creation` splits prompt cache writes by duration and may be missing, in which case both write counts are 0. The prices below are Claude Opus 5.5 list prices per million tokens; another model needs its own three prices.

```python
import anthropic

INPUT_PRICE = 4.00
CACHE_READ_PRICE = 0.20  # differs by model
OUTPUT_PRICE = 20.00

client = anthropic.Anthropic()
response = client.messages.create(
    model="claude-opus-5-5",
    max_tokens=1024,
    messages=[{"role": "user", "content": "Name three sorting algorithms."}],
)
usage = response.usage
cache_writes = usage.cache_creation
hour_writes = cache_writes.ephemeral_1h_input_tokens if cache_writes else 0
five_min_writes = cache_writes.ephemeral_5m_input_tokens if cache_writes else 0
dollars = (
    usage.input_tokens * INPUT_PRICE
    + hour_writes * INPUT_PRICE * 2.0
    + five_min_writes * INPUT_PRICE * 1.25
    + (usage.cache_read_input_tokens or 0) * CACHE_READ_PRICE
    + usage.output_tokens * OUTPUT_PRICE
) / 1_000_000
print(f"${dollars:.6f}")
```